**Four mistaken assumptions about the Spend Limits API**

The Spend Limits API lets Claude Enterprise organizations manage how much each member can spend; Claude Console organizations don't have it. Teams automating it tend to start with a few wrong beliefs.

**"A spend of zero means the member is idle."** The `period_to_date_spend` field also reads `"0"` when the spend reading is temporarily unavailable. No error accompanies it. A report that labels those members inactive can be wrong, so treat the number as informational.

**"Raising someone's cap answers their request."** Suppose a member has asked for a higher limit and an admin calls `POST /v1/organizations/spend_limits` with a larger amount. The member now has the new per-user override, yet the increase request is still pending. The call that writes the override and also resolves the request is `POST /v1/organizations/spend_limit_increase_requests/{id}/approve`.

**"A script can lift the whole engineering group's default."** Writes through this API reach individual members only. Group defaults, seat-tier defaults and the organization default are all set in claude.ai Organization settings.

**"Anyone who says there's an outage should get a temporary raise."** A temporary increase for an incident responder belongs behind the incident management system. For example, the automation can insist on an incident ID that is still live and lists the member as assigned, and it can refuse the raise otherwise. The same system signals the end: when it marks the incident closed, the raise is rolled back.